# Enterprise Grid questions about the Claude Tag API

The Claude Tag API is in beta and available only to Claude Enterprise organizations. A Slack Enterprise Grid is a grouping of several workspaces under one company.

**Can I retrieve the Grid itself as an object?**
No. The Grid is not a resource of this API and has no ID there.

**Which of the Grid's workspaces belong to my organization?**
As long as your organization's connection to the Grid is active, you own each workspace in it that no other organization has connected. After one of those workspaces is set up, meaning Claude Tag holds a settings record for it, it behaves like any other workspace.

**I own a workspace through the Grid. Why does it answer `404`?**
It has probably not been set up. Until it is, filtering List Slack Workspaces by its Slack ID, listing its channels, and looking up a channel in it that isn't set up all return `404`. Setting up a channel there still works, and that request sets up the workspace too, with no settings.

**A Grid-wide channel doesn't appear under any workspace. Where is it?**
A channel shared with the whole Grid can be stored under the Grid's Slack org ID, which starts with `E`. That value is the channel's `slack.workspace_id`. Pass it as `slack_workspace_id` to List Slack Channels to get those channels.

**Where do such a channel's inherited settings come from?**
A channel stored under the Grid's ID inherits any settings that an owner stored on the Grid. The setting's source reports a `slack_workspace`, yet Get Slack Workspace answers `404` for that ID. Check claude.ai to see those settings.